While editing the Anthropic SDK for Ruby itself, a contractor sees his editor flag an error reading "Duplicate type member", and jumping to a definition sometimes lands in the wrong spot. He worries that he has broken something.

Both are known caveats of Sorbet, the type checker that verifies the library's `*.rbi` files. CONTRIBUTING.md in anthropics/anthropic-sdk-ruby says Sorbet should mostly work out of the box when editing the library directly, but `*.rb` and `*.rbi` files are colocated in the same project, with two effects. For go to definition, Sorbet might get confused and may not always navigate to the correct location. And for each generic type in `*.rbi` files, a spurious "Duplicate type member" error is present.

These issues should not otherwise manifest when the library is used as a dependency.